**Letter to a New Teammate: Reviewing Your First Claude API Eval**

Hi Tomás,

Next week you will review the eval that the invoicing team uses to pick between two prompts for their Claude API extraction service. An eval is their scored test suite: cases, a runner that sends them to the model, and a grader. Here is how I would approach it.

Find out on day one whether it executes. Push a handful of cases through it end to end, or locate a recent results file. It is surprisingly common for people to argue about the quality of an eval whose code does not currently run, so hold any deeper analysis until you have seen real output.

After that, take your answers from the code, the config and the data. The README is not your evidence. If you want to know how a pass is decided, open the grader.

The review matters because the team's prompt choice is only as good as the instrument behind it. A faulty eval does not announce itself; it prints numbers that look confident and point the wrong way. When a result is truly startling, the usual explanation is a bug in the eval rather than a discovery about the model.

Last, think about how you write it up. You may find something odd, say a category holding most of the cases, and be tempted to file it as a defect. The author almost always knows something an outsider does not, and that context may justify the choice. Phrase your findings as observations and suggestions: "Most cases are scanned invoices. If that mirrors real traffic, it makes sense; otherwise I'd suggest adding other types."

Good luck,
Ines